One volunteer reads every comment on an open-source project's discussion board and is falling behind. The maintainer wants software to remove the worst comments and pass along only the doubtful ones.

A Claude risk-assessment function suits this split. Anthropic's Python example, `assess_risk_level(message, unsafe_categories)`, prompts `claude-haiku-4-5-20251001` through the Claude API for a JSON object. From it, the function returns a risk level, the violated categories and an optional explanation. The levels are 0 (no risk), 1 (low), 2 (medium) and 3 (high). A larger system can use the number to filter content automatically or to flag comments for human review:

```python
risk_level, violated_categories, explanation = assess_risk_level(
    comment, unsafe_categories
)

if risk_level == 3:
    action = "block"
elif risk_level == 2:
    action = "human review"
else:
    action = "publish"
```

These thresholds are the maintainer's own choice, and moving them changes how aggressive the moderation is.